**Q: One of my families holds most of its private investments in a trust. If I ask Claude for Financial Advisors for an alts brief on just the trust, will it roll everything up to the household anyway?**

It should not. The alts-brief skill tells Claude to take your "identity grain", meaning the level of entity you named, literally. The rule exists because alternative investments are frequently held below the household level: in an IRA, a trust, a single person's name or one named account. A request for "the Whitmore Trust" or "the Harrington IRA" means that entity and not the whole household. The instruction runs both ways: Claude is not to silently widen a named account up to its household, and it is not to narrow a household down to one account.